**On-call runbook: output complaints for a service built on Claude Sonnet 5**

Find the complaint, then apply the fix. Claude Sonnet 5 on the Claude API uses adaptive thinking by default, and its effort parameter trades intelligence against token spend.

**"The answer ends mid-sentence."** Look for `stop_reason: "max_tokens"` and a response that is nearly all thinking. At `high`, `xhigh` or `max` effort, adaptive thinking can consume a large share of the budget on long tasks, so thinking and tool calls need headroom. Raise `max_tokens` or drop to `medium`. Check where the limit came from as well: the new tokenizer in Claude Sonnet 5 produces approximately 30 percent more tokens for identical text (the exact figure depends on content and workload shape), so a value tuned for Claude Sonnet 4.6 might be too small.

**"It skims hard problems."** Raise effort to `high` or `xhigh` first. Prompting comes second, when latency forces `low` or finer control is wanted at `medium`:

```text
This task involves multistep reasoning. Think carefully through the problem before responding.
```

**"It thinks too often."** Large or complex system prompts can cause extra thinking blocks. Add steering, then measure its effect on performance:

```text
Thinking adds latency and should only be used when it will meaningfully improve answer quality, typically for problems that require multistep reasoning. When in doubt, respond directly.
```

**"Reply lengths are all over the place."** Claude Sonnet 5 sizes responses to task complexity, usually brief for simple lookups and longer for open-ended analysis. If the product needs a particular verbosity, tune the prompt. To shorten:

```text
Provide concise, focused responses. Skip non-essential context, and keep examples minimal.
```